A failed request or a higher output token count can both trace back to one habit: rebuilding conversation history without the thinking that came with Claude's earlier replies. The safe practice on the Claude API is to resend assistant turns in exactly the form they arrived, thinking blocks included, apart from turns kept after a compaction's summary, which have separate rules. It applies to models with preserved thinking, a group that includes Claude Sonnet 5.5 and Claude Fable 5.2.